**Comparing the upgrades that `wrap-up` weighs**

A founder who has built a Claude Managed Agent with the anthropics/launch-your-agent repository can trigger its `wrap-up` skill by typing "/wrap-up" or saying "wrap up", "close it out" or "where do things stand with my agent". It is also meant to run when a `/launch-your-agent` build ends. One part of its output, "Here's what's next", has Claude choose 1–2 extensions from the v1/v2 plan, the written list of larger steps, that matter most for this founder's use case. Four standard candidates are weighed alongside whatever the plan already holds.

| Candidate | Condition or detail |
|---|---|
| Delivery via a connector | Slack or email, gated with `always_ask` |
| Memory store | Worth considering if runs repeat themselves |
| Wiring a connector for real | Applies to a connector that is currently mocked |
| Generated interface | Suggested when it suits how the founder will actually use the agent |

The generated interface is a page or small app that Claude Code builds in a follow-up session. It takes one of three shapes depending on the need: graphical output for results that want charts, a results viewer that pulls outputs and verdicts via the Files/Sessions API, or a simple way to interact with the agent by kicking off a run, steering it and answering its confirmations.

All of these remain suggestions. The skill reports and proposes without re-litigating design decisions, so a founder who accepts an upgrade makes the change afterwards through `/launch-your-agent` or an ordinary conversation. Because `wrap-up` is idempotent, running it again just refreshes the overview page and tables.